Working from a terminal instead of the Claude Desktop app starts with choosing an installer by environment. A Homebrew user runs `brew install --cask claude-code`. A Windows user in PowerShell runs `irm https://claude.ai/install.ps1 | iex`. Anyone on WSL, Linux or macOS can run `curl -fsSL https://claude.ai/install.sh | bash`. Each of the three commands installs the same tool, Claude Code, and whichever one was used, `claude --version` is the check that confirms it is installed.